**Q: Are all of Anthropic's model documents called "system cards"? I'm citing the older generations and want the titles right.**

No. The documents for Claude 3 and Claude 2 carry the title "Model Card" instead. Cite them as follows:

- Claude 3 Model Card, https://www.anthropic.com/claude-3-model-card, which documents the Claude 3 models in detail and includes the latest 3.5 addendum.
- Claude 2 Model Card, https://www.anthropic.com/claude-2-model-card, which documents the Claude 2 models in detail.

Their addresses end in `model-card` to match. The other entries on the Model cards page of the Claude Platform documentation, such as the Claude 4 System Card, use "System Card" in the title.